**Tracing `cma-dispatcher` and `cma-sandbox` objects to their origin**

Suppose a Kubernetes namespace holds a SandboxTemplate, a SandboxWarmPool and a ServiceAccount named `cma-sandbox`, along with a Deployment, a Service and RBAC objects for `cma-dispatcher` and a set of NetworkPolicies. That is the full list of what one Helm release installs for a single environment's sandboxes. The chart behind the release is `cma-sandboxes`, kept in the anthropics/anthropic-cli repository under `sandboxes/kubernetes/chart`.